QuanterLab is a plugin listed in the Claude marketplace on claude.com, and it operates through the user's own QuanterLab account. According to its listing, it lets a person test trading rules that are written in words. Those rules can then be checked on years they never saw. The listing ties both the testing and the checking to the QuanterLab account.